A regional sales manager at a furniture company keeps her team's numbers in her company's cloud analytics platform and is tired of copying figures into a chat window whenever she wants Claude's help. She wonders whether Claude can reach that data directly.

Her company uses Qlik Cloud, and the Claude Marketplace has a listing for this, called Qlik, at claude.com/marketplace/plugins/qlik. Its tagline is "Unlock the power of your trusted data from Qlik." The listing connects Claude to the user's Qlik Cloud tenant, meaning the organization's own Qlik Cloud environment, so that the user can work with trusted, governed data and analytics. To start, she opens the listing page and selects "Add to Claude," which opens in a new tab.